When two Privacy Impact Assessments (PIAs) on one activity disagree and nothing points this out, the reviewing attorney has no way to see the contradiction. Anthropic's claude-for-legal privacy-legal plugin addresses this by making a newer PIA give its reason for superseding the old one, whether a scope change, new data category, vendor change or regulatory change. It must also list the conclusions that carried over and explain those that were revised. The rule is part of the `pia-generation` skill.